Four values classify API keys by type in the Claude API's beta organization API. Two of them, `"service_account"` and `"user"`, are also the values allowed for the `type` field of `BetaAPIKeyCreatedBy`, the object that describes a creating actor. The remaining two are `"legacy_admin"` and `"legacy_workspace"`. This four-value set for the type of an API key is named `BetaAPIKeyType`.